**Q: New to admin work here. Since our last policy push, no plugin I pass to Claude Code's `--channels` flag gets accepted. Where should I look?**

Check `allowedChannelPlugins` in your managed settings, the policy your organization deploys to each machine. On Claude Code v2.1.267 or later, an invalid value for that key is enforced as an empty allowlist until you fix it, which means no channel plugin passed to `--channels` is admitted. If only one entry is invalid, Claude Code strips that entry and enforces the others.

Versions before v2.1.267 behave differently: they drop the whole key when its value or any entry in it is invalid. `claude doctor` lists invalid entries along with their source and field.